**Years on Vertex AI taught me to expect Claude features to be trimmed there. I'm carrying that same mental list over to Claude Models on Google Cloud (Anthropic managed). Reasonable?**

Drop that list. Vertex AI is operated by Google and has its own endpoints, request format and feature set. The Anthropic-managed offering is the Claude API, operated by Anthropic and reached through a Google Cloud project, so Vertex AI's feature limits are the wrong baseline.

Start from what holds for the Claude API, then subtract only the documented platform and feature-availability differences. Examples are that MCP tunnels aren't available and that most of the Admin API isn't offered.

The client follows the same split. `AnthropicVertex` is for Vertex AI and is a mistake here. In Python and TypeScript, use `AnthropicGoogleCloud`, which is in beta.